**One brief for all Cowork chats and scheduled tasks**

A person using Claude Cowork may want the same background and preferences applied wherever Claude is working for them, in a live chat as well as in a scheduled task that recurs. Writing that brief a single time in Settings achieves this, since Claude then refers to it in each session. Cowork's name for this saved, always-referenced brief is global instructions.